A user profile and a machine profile for Claude Desktop on third-party (3P) can both be present on one macOS device, and that combination can make the app show the standard claude.ai sign-in screen instead of the home screen. The fix has two steps in order. Copy the keys that you still need into the machine profile, then remove the user profile.